A game studio uses Claude Fable 5.1 for two jobs: an agent that reworks engine code, and a helper that drafts routine patch notes. The developer wants the most capability for the first and faster turnaround for the second, without changing models.

The effort parameter handles this by setting how many tokens Claude spends, through `output_config.effort` in the Messages API. Claude Fable 5.1 offers all five levels, `low`, `medium`, `high`, `xhigh` and `max`, and the place to begin is the default, `high`. The engine agent can step up to `xhigh` or `max`, meant for the most capability-sensitive agentic and coding work. Patch notes can step down to `medium` or `low`, which suit routine or latency-sensitive work, once the studio's evals confirm quality holds.

At `high` or above, `max_tokens` should be large. It is a hard cap covering thinking and response text together.